Investors asked the CTO of a warranty-letter drafting startup how settled the technology is behind its plan to have appliance retailers pay for their own Claude usage. The plan depends on Linked billing, in which customers link their organizations to an app and Anthropic charges them for requests billed to them.

Linked billing apps are built on Claude Platform OAuth, and Claude Platform OAuth is a Beta Service. That means prerelease software, provided under the startup's agreement with Anthropic, such as the Commercial Terms of Service (https://www.anthropic.com/legal/commercial-terms), and under the Service Specific Terms (https://www.anthropic.com/legal/service-specific-terms). Its endpoints, parameters and behavior can change while the beta lasts, and it might not be suitable for production use. The CTO should tell investors this and plan engineering time for adjusting to changes.